# Decision guide: what is blocking this action in Claude Code?

When Claude Code refuses an action, the wording usually shows where the limit comes from. These questions sort the common refusals.

**Does the message mention trust?**
`Error: Workspace not trusted` has two triggers: starting Remote Control and running `claude ultrareview`. In either case the obstacle is the workspace's trust state.

**Did Ultrareview fail to launch?**
`Ultrareview could not launch` is only the first half of the message. Read what follows the colon. If the reason involves sign-in, plan, or provider, the Ultrareview requirements are what to check.

**Does it question who owns the folder?**
A skill that injects dynamic context has its shell commands put through permission checks. ``Couldn't run `<command>` for <name>`` can appear when the current folder or one above it resembles a bare git repository that may not be yours, or holds a file named HEAD or .git that may not be yours. Inspect the parent folders as well as the current one.

**Does it name managed scope or managed settings?**
For MCP (Model Context Protocol) servers there are two separate refusals. `Cannot add MCP server to scope: managed` means Claude Code won't add a server to the managed scope. `Cannot add MCP server: your organization's managed settings allow only MCP servers that plugins provide` means your organization has limited MCP to servers supplied by plugins.

**Does the server's name begin with "claude.ai "?**
That prefix marks a claude.ai connector. Claude Code can't remove these connectors, so retrying the removal from Claude Code won't help.